Standing mode, the scheduled sweep of the crm-autopilot skill in Anthropic's small-business plugin, defines a quiet deal as one with no activity in 14 or more days, or one whose close date has passed while it is still open. Quiet deals are ranked by value first and then by how long they have been silent. The skill's reason for ranking is that an owner will act on three quiet deals and ignore a list of twenty.